**Amazon Bedrock, Claude Platform on AWS, Google Cloud and Microsoft Foundry: preserved thinking**

Amazon Bedrock, Claude Platform on AWS, Google Cloud and Microsoft Foundry all run the preserved-thinking check. On models with the feature, such as Claude Fable 5.1, the check requires a replayed thinking block to match the system prompt, tools and messages that preceded it. Whichever platform serves the request, the response is the only place where the result is visible. The diagnosis header, which names the cause of the first failing block, may or may not be forwarded on a 200; each platform decides that.